# How to meet the preconditions for screen share raw data on Windows

These steps follow the Windows Meeting SDK guide in the partner-built Zoom plugin from anthropics/knowledge-work-plugins. They apply to an app that wants raw frames, meaning YUV420 image data, from a participant's screen share.

**1. Confirm recording permission.** Raw data access requires it. The app qualifies as host, as co-host, or by having recording permission granted. The guide's check uses `g_recordController`, an `IMeetingRecordingController`:

```cpp
bool checkPermission() {
    SDKError err = g_recordController->CanStartRecording(false, 0);
    if (err != SDKERR_SUCCESS) {
        std::cout << "Requesting recording permission..." << std::endl;
        g_recordController->RequestLocalRecordingPrivilege();
        return false;
    }
    return true;
}
```

Any result other than `SDKERR_SUCCESS` leads to a request for the local recording privilege and a return value of false.

**2. Call `StartRawRecording()`.** This call on the recording controller must come before the subscription to the share.

**3. Find out who is sharing.** Ask the share controller, `IMeetingShareController`, through `GetViewableSharingUserList()`. When more than one participant may be sharing, this is the call that returns all of them. Video capture draws its user list from the participants controller instead, so code written for video uses a different controller at this step.

**4. Subscribe only once a share is under way.** The guide warns against subscribing before sharing starts. If nobody is sharing, there is no share data to receive. With a sharing user's ID in hand and a renderer created, the subscription is one call:

```cpp
err = g_shareRenderer->subscribe(userId, RAW_DATA_TYPE_SHARE);
```